A third of the Claude Cowork sessions Anthropic sampled between May 11 and 31, 2026, precisely 33.4%, involved work like reconciling spreadsheets, creating onboarding checklists and gathering scattered updates into one report. Because finance, HR and administrative staff, among others, all do this kind of task, Anthropic found the large share unsurprising. No category was bigger, and Anthropic's taxonomy names it "business process and operations."